Did the comparison find a difference, or did it never yield a result? On the Claude API, cache diagnostics answers through the name of the type. Names ending in `_changed` point to the first place where the current and previous requests diverged. The remaining two, `previous_message_not_found` and `unavailable`, stand for cases with no comparison produced. Both kinds arrive in the same shape, a `diagnostics` field that holds a non-null `cache_miss_reason` object.